**Why a Cowork member can't pick "Always allow" on a write tool**

A Claude Enterprise member whose custom role grants a connector at "Always allow" may still be unable to select that approval for the connector's write-capable tools in Cowork. Editing the role won't change this, because role grants have no power over the extra control involved. That control lives at the organization level and starts out turned off. Its name is Allow "Always allow" for connector tools, and it applies on top of whatever the role permits.